One enormous prompt handles everything in Amara's publishing pipeline: it sorts submissions by genre, edits them and writes a blurb. It has grown hard to manage, and she cannot decide whether to split the job into fixed steps or let Claude decide what to do next.

That choice is the subject of the "Agents and workflows" module in the Claude Academy course "Building with the Claude API". Following an opening lesson with the same name, three lessons cover workflow patterns: Parallelization workflows, Chaining workflows and Routing workflows. The module then turns to Agents and tools and Environment inspection. Its last lesson, Workflows vs agents, compares the two options that Amara is weighing. A "Quiz on Agents and Workflows" follows, and the course's Final Assessment comes after it. The course is at academy.claude.com.